**Task titles from Claude Desktop are showing up in Spotlight and when I right-click the Dock icon. Can an admin turn that off on 3P?**

Yes, with a trade-off. Claude Desktop on third-party (3P) adds entries to the operating system in places such as the macOS Dock menu and Spotlight, the Windows taskbar jump list, and folder menus. These entries can include the titles of Code sessions and tasks, and the paths of folders.

Set `disableDeepLinkRegistration` to `true` to remove the entries. The same setting also stops `claude://` links from opening the app. Signing in to a plugin server outside **Code** needs those links, so check whether your users depend on that sign-in before you apply the setting.